**Q: My manager will only read the "Bottom line" of the asset-comps report. Will it tell her whether we should license the drug?**

It won't. In the competitive map produced by the asset-comps skill (anthropics/life-sciences on GitHub), the Bottom line is a reading of the evidence. It isn't a recommendation to invest, license or prescribe.

She will get one or two short paragraphs, about 150 words in all. They cover where the subject asset (the drug being analysed) sits in the landscape, the two or three most direct threats and why, who reaches the market first and when, which patients remain open, and what would change the picture. Each statement rests on evidence given further down in the map.